### Filling in a feature matrix: adaptive thinking

*Two columns left: release status by platform, and ZDR. I had it down as beta on Google Cloud from memory.*

Change that cell to stable. Adaptive thinking, in which Claude determines for each request whether to think and how much, has stable status on all of these:

- Claude API
- Amazon Bedrock
- Amazon Bedrock (bedrock-runtime)
- Claude Platform on AWS
- Claude Models on Google Cloud (Anthropic managed)
- Claude Models on Google Cloud (Google managed)
- Microsoft Foundry

For the other column, the feature is eligible for zero data retention (ZDR). Record the condition alongside it: restrictions apply to Covered Models.